`mcpScheduledTaskApprovalLifetimeDays` is a managed-configuration key of Claude Desktop on 3P that makes standing MCP tool approvals on scheduled tasks expire. For an expiry, it takes a whole number of days from `1` to `3650`, which should be comfortably longer than the time between a task's runs. With `30`, the prompt's option reads **Allow for 30 days**, the 30 days count from the moment the user chooses it, and afterward the task asks again. The key requires Claude Desktop 2.7032.0 or later, and administrators add it after their devices run that release.